**How a self-hosted Claude Managed Agents server learns to send email**

Risk detection, a feature of self-hosted Claude Managed Agents, emails you when a daily check finds new high-risk sessions and when it pauses an agent. The server sends those emails through an SMTP server that you provide, and seven settings describe the arrangement. Each one has a name in the settings file's dotted form and a matching environment variable.

| Setting | Environment variable |
| --- | --- |
| `mail.host` | `CMA_MAIL__HOST` |
| `mail.port` | `CMA_MAIL__PORT` |
| `mail.from` | `CMA_MAIL__FROM` |
| `mail.recipients` | `CMA_MAIL__RECIPIENTS` |
| `mail.username` | `CMA_MAIL__USERNAME` |
| `mail.password` | `CMA_MAIL__PASSWORD` |
| `console.url` | `CMA_CONSOLE__URL` |

The variable names have a double underscore where the setting has a dot.

On Docker Compose and on Kubernetes, six of the seven belong in the settings file. The exception is `mail.password`, which holds the password for the account named in `mail.username`. It is environment only, so you supply it as `CMA_MAIL__PASSWORD`, and it has no default value.

Three settings are required: `mail.host`, `mail.from` and `mail.recipients`. None of them has a default to fall back on. The requirement takes effect as soon as any `mail` setting other than the password is present. From that point, the server refuses to start until all three have values. For example, a settings file whose `mail` block contains only `port` stops the server from starting, because the host, the sender and the recipients are missing.